# Review comments on a release checklist for a directory plugin

A pull request adds the checklist below to a repository whose Claude plugin, in the folder `summarizer`, is headed for Anthropic's directory through the developer portal at claude.ai/directory/manage.

```text
1. From inside summarizer/, run: claude plugin validate ./summarizer
2. If it passes, the portal's Validate step will pass too
3. Make the repository public before opening the portal
4. Track tag v1; later commits to main are picked up automatically
```

**Line 1.** The working directory is wrong. `claude plugin validate ./<plugin-folder>` runs from the folder that contains the plugin folder, so run it one level up:

```bash
claude plugin validate ./summarizer
```

**Line 2.** Please drop this promise. The command finds formatting and structure problems, but the portal's **Validate** step runs more checks than it does. What the directory examines includes `plugin.json`, the README, the license, and everything else in the plugin folder.

**Line 3.** This is earlier than necessary. The repository may remain private during validation and submission. It has to be public before the listing goes live, so move the item to that point.

**Line 4.** A tag doesn't behave this way. **Branch or tag** names what the directory follows for new versions, and a tag remains on its commit until someone changes the tag. To follow `main`, enter that branch, or leave the optional field blank if `main` is the default branch.

**Missing item.** Add a line for reading the Anthropic Software Directory Terms and the Anthropic Software Directory Policy, since every plugin in the directory must comply with both.